Checking why a Reddit ad was rejected, viewing change history and performance reports, pausing, adjusting budgets and making edits are tasks that a Claude marketplace listing assigns to a single component. Posts are in its scope as well, along with ad accounts, campaigns, ad groups and ads and their status. This is `reddit-ads`, included in the Social Ads by OG plugin.